# Lab: two positions for the same effort message (Python SDK)

This lab uses per-message effort, a Claude Messages API beta, on Claude Opus 5.6. A demanding first turn runs at `high`, and a routine follow-up drops to `low`.

```python
client = anthropic.Anthropic()

effort_low = {"role": "system", "content": [], "output_config": {"effort": "low"}}
follow_up = {"role": "user", "content": "Restate that plan as one sentence."}

response = client.beta.messages.create(
    model="claude-opus-5-6",
    max_tokens=4096,
    output_config={"effort": "high"},
    messages=[
        {"role": "user", "content": "Plan a database index cleanup in three short steps."},
        {"role": "assistant", "content": "1. List unused indexes. 2. Drop them. 3. Compare query times."},
        effort_low,
        follow_up,
    ],
    betas=["mid-conversation-output-config-2026-07-01"],
)
```

**Step 1. Predict the level of the reply.** Here `effort_low` follows an `assistant` turn, so the change waits for the next `user` turn with new input. That turn is `follow_up`, and its reply uses `low`.

**Step 2. Swap the last two entries.** Now `effort_low` comes directly after `follow_up`, a `user` turn with new input. Claude's reply to that same turn uses `low`, so both orders give the same level in this request.

**Step 3. Consider a tool loop.** Suppose `effort_low` followed an `assistant` turn and the next `user` turn held only `tool_result` blocks. Such a turn is not new input, so the reply to it would remain at `high`.

**Step 4. Delete the `betas` line.** With the original order, the API returns a 400 error, `messages.2.output_config: Extra inputs are not permitted`, because the `system` message is at index 2. Callers of the Amazon Bedrock InvokeModel API (`bedrock-runtime`) supply the beta value in the request body's `anthropic_beta` array instead of the header.